**MCP Inspector version 1 and version 2**

Version 1 of the MCP Inspector looks different from version 2. The inspector is the browser-based tool in the Python SDK for the Model Context Protocol (MCP) that tests and debugs servers. One visible difference is the button that runs a selected tool: version 1 labels it "Run Tool", while version 2 labels it "Execute Tool".